`stop_reason.event_ids` lists the events that a Claude Managed Agents (beta) session is waiting on. Read it on the session's latest `session.status_idle` event when `stop_reason.type` is `requires_action`, the value that means the session is waiting on you. You get that event by listing the session's events with a type filter, descending order, and a limit of one:

```text
types: session.status_idle
order: desc
limit: 1
```